Azure Kubernetes Service (AKS) has its own path to the Claude API under Workload Identity Federation: its workloads use Entra Workload Identity. VMs, VM Scale Sets, App Service, Functions and Container Apps instead use a managed identity and request its JSON Web Token (JWT) from the platform's local token endpoint. Only the way the token is obtained differs. On both paths it carries the tenant-specific Microsoft Entra issuer, with the managed identity's object ID in `sub` and `oid`.